Student scores by subject keep coming back as `{}` while the other fields of Claude's structured output are filled in, and nothing reports a failure. Look at how the field is declared. If it is a dictionary, for example `z.record()` in Zod or `dict[str, float]` in Python, the Claude SDK has sent it as an object without keys. When the subjects are known ahead of time, name each one as a property. When they are not, change the field to an array of `{key, value}` items.